Reading the permissions for a bucket behind a Claude-based newsroom research tool, an editor's IT partner spots a role that can delete files and asks whether it could erase them for good.

In the Enterprise Frontier Safeguards (EFS) Amazon S3 setup on Claude Platform, that is the maintenance role, with the policy `anthropic-maintenance`. Under `slab/`, `media/`, `slab-manifest/` and their `safeguards-data/` copies, it can read, write and soft-delete. It holds `s3:DeleteObject` but never `s3:DeleteObjectVersion`, so it cannot remove an object version.

The role also reads S3 Inventory reports under `inventory/` and `safeguards-data/inventory/`, reads the bucket's configuration, and uses `kms:GenerateDataKey` and `kms:Decrypt` on the bucket's key only through S3.

One grant may show no activity: `s3:ListBucketMultipartUploads`. Anthropic did not make that call when the file was written, and it is included so that a later use needs no update. The role's policy should stay unedited after applying.